Write denies in Anthropic Sandbox Runtime (srt) on Linux are read-only bind mounts, and a bind protects a path only in the mount namespace where it was made. Creating a user namespace takes no capability, yet it gives its creator a full capability set over a private copy of the mount tree, from which the binds can be removed. A sandboxed command therefore may not create a user namespace by default.